T-Mix is a T-Mobile offering that gives customers more freedom to personalize their wireless plans and choose the benefits that matter most to them. Anthropic's article of December 17, 2026 gave its nationwide launch date as November 5. According to that article, T-Mobile brought T-Mix to life in just a few months, with Claude helping its engineers work across complex systems and accelerate development.